**I copy-pasted my coordinator's `agents.create()` arguments to build the worker agents, `multiagent` block and all. Harmless?**

Remove that block from the workers. Claude Managed Agents multiagent sessions (beta) support one level of delegation: a coordinator delegates to the agents on its roster, and an agent placed on that roster must not have a `multiagent` field of its own. Only the coordinator's config carries `multiagent`, with type `multiagent_20261001` and the roster in `subagents.predefined_agents`. Each worker keeps its own model, `system` prompt, tools, MCP servers and skills. If you wanted the copied block for more parallelism, nesting isn't needed, because the coordinator can spawn each rostered agent many times, up to 25 child threads per session.